# Design Note: One Request Builder With a Cost-Quality Setting

**Goal.** A Java application sends both quick lookups and hard analysis questions to the Claude API. We want callers to choose a point between cost and quality, while one method builds every request for Claude 4.6 and later models.

**Thinking mode.** The method uses adaptive thinking, which Anthropic recommends for Fable / Mythos 5/5.1/5.2, Opus 4.6+ and Sonnet 4.6+. In this mode Claude settles, request by request, whether to think and for how long, so callers supply no token count.

**Caller's setting.** Callers pass an effort level. The Claude Java SDK defines five in `OutputConfig.Effort`: `LOW`, `MEDIUM`, `HIGH`, `XHIGH` and `MAX`. Pairing one of them with adaptive thinking is what gives control over the cost-quality tradeoff. The value travels inside an `OutputConfig` passed to `.outputConfig(...)`, because the params builder itself exposes no `.effort()` method.

```java
import com.anthropic.models.messages.MessageCreateParams;
import com.anthropic.models.messages.OutputConfig;
import com.anthropic.models.messages.ThinkingConfigAdaptive;

static MessageCreateParams build(String model, OutputConfig.Effort effort, String question) {
    return MessageCreateParams.builder()
        .model(model)
        .maxTokens(16000L)
        .thinking(ThinkingConfigAdaptive.builder().build())
        .outputConfig(OutputConfig.builder().effort(effort).build())
        .addUserMessage(question)
        .build();
}
```

**Why the thinking call is explicit.** On Claude Opus 5 the line is redundant, since that model runs adaptive thinking by default and treats the explicit config as equivalent. Opus 4.8 and Opus 4.7 behave differently: without `.thinking(...)` they do no thinking at all. Because the model id is a parameter here, keeping the call means that a switch between Opus 4.7, Opus 4.8 and Claude Opus 5 leaves adaptive thinking on.